**Are tool calls and tool results part of the checked history?**

They are. With preserved thinking, the Claude API verifies that everything ahead of a replayed `thinking` block matches what preceded it originally, and earlier tool exchanges are included. A client that shortens or empties a result it already sent gets the pattern `tool_results_rewritten`. One that rewrites the encoding of a past call's `input`, or normalizes it, gets `tool_use_rewritten`. The kind reported for either is `blocks_modified`.